A developer who wants Claude to have extra context and callable tools usually faces a pile of repetitive integration code. One communication layer exists to remove that chore: it gets context and tools to Claude while specialized servers do the integration work, so the developer does not build each tool function by hand. That layer is the Model Context Protocol, abbreviated MCP.